A developer who tracks his work in Notion wants an agent there to do more than discuss his code; he wants it working with his actual repositories and running them. Notion's flow for Claude agents covers this. Users connect their GitHub, pull in their repos through that connection and then run the code. Two parts of Claude Managed Agents, the Anthropic product that Notion's External Agents feature is built on, support the flow. Notion product manager Eric Liu said the sandbox is really important for anyone who wants coding use cases, and that the GitHub endpoint in Managed Agents was really useful. The developer's first step is to connect his GitHub, which makes his repos available to pull in.